**Diff viewer and preview pane in Claude Code desktop: what's new?**

Both changed in the redesign Anthropic released on April 14, 2026. The diff viewer, where you review the changes Claude made, is faster and was rebuilt for performance on large changesets. The preview pane was expanded: it can open HTML files or PDFs inside the app, in addition to running local app servers. These two tools are part of a set that Anthropic moved into the Claude Code desktop app so users can review and ship Claude's work without leaving it.